**Seeing "the Bundle Domain is read-only" in a Claude Tag API response**

The message "the Bundle Domain is read-only" arrives with status `400` from the Claude Tag API, a beta feature for Claude Enterprise organizations only. "Bundle Domain" means a domain entry, an item of a Bundle that allows or blocks hosts. The message tells you that the request tried to update or delete an entry that is read-only. Such an entry is edited or removed in claude.ai, and your Anthropic account team can be asked about one that claude.ai doesn't list. The error code behind this message is `domain_read_only`.